Fatima maintains an open-source library and has set up small helpers in Claude Code that do simple chores, such as collecting file lists, in their own context. After she moved her main session to Opus for a tricky redesign, her spending rose more than she expected, even on those chores.

The helpers are subagents, and their requests draw on her usage too. A switch to Opus in Claude Code also applies to the subagents that inherit the session's model, so her file-listing helper had moved to Opus along with the main conversation.

For simple subagent tasks, the remedy is to name a smaller model in the subagent configuration:

```yaml
model: haiku
```

With that line in place, the chore subagent runs on Haiku while Fatima continues the complex, multi-step redesign on Opus in her main session.